**From 5 to 10 watched pages, and styled Markdown**

Ten is the number of published items that one Claude Code session can watch simultaneously for republishes made elsewhere, double the previous 5. The release that raised the limit, 2.1.271, also gave published Markdown files the look of styled document pages: syntax-highlighted code, document typography and a title header. Both improvements concern Claude Code's artifacts.